**`--stream` alongside the other `ant messages create` options**

`--stream` tells the `ant` command-line tool to stream Claude's reply from the Messages API. It takes no value in the command and is used together with `--model` for the model ID, `--max-tokens` for the output limit and `--message` for the user turn. The following command streams a reply from Claude Opus 5.6:

```bash
ant messages create --stream \
  --model claude-opus-5-6 \
  --max-tokens 1024 \
  --message '{role: user, content: "Hello"}'
```